On startup NDAs, the nda-review skill in the commercial-legal plugin of Anthropic's claude-for-legal repository says that startups will usually take the company's paper, meaning the company's own NDA form. The skill draws a practical consequence for triage: if the NDA a startup sends has issues, the fastest path is often "let's use ours" rather than redlining, or marking up, the startup's document.